The cwc-makers plugin for Claude Code remains useful after onboarding an M5Stack Cardputer-Adv. The user can ask Claude to build whatever they want next for the device, for example a magic 8-ball, a pixel pet or a weather ticker. Claude writes the app in MicroPython and pushes it to the Cardputer, and doing so does not require re-flashing the device.